**The shortest way to route a Claude apps gateway to the Anthropic API**

To have a Claude apps gateway forward inference to Anthropic directly, get an API key from the Claude Console and expose it to the gateway as an environment variable. No endpoint needs configuring, since `https://api.anthropic.com` is the default `base_url`. What remains is one item in the `upstreams` list of `gateway.yaml`, naming `provider: anthropic` and placing the key in `auth.api_key`:

```yaml
upstreams:
  - provider: anthropic
    auth:
      api_key: ${ANTHROPIC_API_KEY}
    # base_url: https://api.anthropic.com   # default
```